"Claude for Investing Teams" is an on-demand Anthropic webinar that teaches, among other things, a way to get consistent results from Claude across an investment team. The team encodes its screening criteria and its memo formats once, so that everyone on the team gets the same output. The webinar addresses deal teams, analysts, portfolio operations and investor relations professionals at private-markets firms.